# How to Finish a Nightly Catalog Job Sooner on the Claude API

Suppose a retailer sends new product listings to the Claude API every night for categorization, and the only wait that matters is when the whole job ends. Work through these steps.

1. **Remove work that needs no model.** Converting a supplier's CSV row to JSON, fetching a brand record by its key and computing a unit price are all things application code can do. Sending them through Claude adds a wait and returns nothing that code would not have produced.

2. **Collapse mechanical tool sequences.** If Claude must make a run of tool calls with no reasoning between them, try programmatic tool calling. Claude writes one script that performs all the calls, and it is not sampled again until the script finishes. The feature has a fixed overhead, so skip it for a few small calls, or where Claude must read each result before choosing the next call.

3. **Group listings.** Where the task allows, put several listings in one request instead of one each. This alters the model's input, so score every listing's category on an eval (a test set with known good answers) rather than only checking that the request succeeded.

4. **Send independent requests concurrently.** Listings that do not depend on one another have no reason to queue.

5. **Look up your rate limits.** Once requests run concurrently and carry packed items, rate limits set the bound on how early the job can end. Check the current limits when estimating the finish time.